**Q: I vaguely remember a figure saying nearly four in five Claude Code conversations are automation tasks. Is that right?**

That's right. Kashyap Coimbatore Murali's Claude Code ROI guide, in the anthropics/claude-code-monitoring-guide repository, cites Anthropic's research on the impact of AI on software development (https://www.anthropic.com/research/impact-software-development) for the finding that 79% of Claude Code conversations were automation tasks. The number comes from Anthropic's research, and the interpretation belongs to the author of the guide. Murali reads the 79% share as evidence that teams are seeing real productivity gains going far beyond simple code completion, and adds the view that models can automate more than they augment as they get better.